`actor.user_id` is the primary key for joining Compliance API activities to a SIEM (security information and event management system), where it maps to the identity provider's stable user identifier. The value is opaque, is consistent across every Compliance API endpoint and activity payload, and stays the same when a user's email or display name changes. `actor.email_address` joins to directory email when a stable ID is unavailable. Both fields are present when `actor.type` is `user_actor`, so test that discriminator before reading them.